**`ClaudeSDKClient.rewind_files()`**

`rewind_files(user_message_id)` restores files to the state they were in at the specified user message. It is an async method on `ClaudeSDKClient` in the Python Agent SDK, takes the user message's ID as a string, and returns `None`. The method depends on file checkpointing and requires `enable_file_checkpointing=True`.

```python
async def rewind_files(self, user_message_id: str) -> None
```